**Removed the key from the container, CI still uses it**

*Production is on Workload Identity Federation now, yet our pipeline jobs keep authenticating to the Claude API with the old key. No warnings anywhere. Ideas?*

A leftover `ANTHROPIC_API_KEY` is the likely cause. That variable ranks above the federation tiers in the Anthropic SDK's credential precedence, where the first source that yields a credential wins, so it overrides federation silently.

Clearing one location isn't enough. The key has to be unset everywhere the workload runs: the container environment, CI secrets and shell profiles. In your case, start with the CI secrets. To see which source the job ended up with, run this CLI command inside it:

```bash
ant auth status
```

It reports which credential source won.